A transcript from a Claude Managed Agents session goes away only when you delete it, because sessions in this beta are stateful resources. In eligibility terms, Managed Agents falls outside zero data retention (ZDR). One setup is exempt from that rule, namely Managed Agents that is self-hosted and covered by Legacy ZDR.